Looking only at sessions will not reveal the night when a scheduled agent never started, because a rejected trigger creates no session to inspect. Claude Managed Agents (beta) covers that gap by recording each attempt a scheduled deployment makes. If session creation was rate-limited or the environment had been archived, the record shows a null `session_id` alongside an `error`. If the attempt worked, `session_id` points to the new session. These records are called deployment runs.